**What's the syntax for allowing upstream IP ranges in the MCP tunnel proxy config on Claude Platform? I also want loopback while testing on my laptop.**

Write a YAML list of CIDRs under `allowed_ips`, nested inside `upstream`, in `config/mcp-proxy.yaml`:

```yaml
upstream:
  allowed_ips:
    - 10.0.0.0/8
    - 172.16.0.0/12
    - 192.168.0.0/16
    - 127.0.0.0/8       # loopback, for local testing only
```

The first three entries are the RFC1918 private ranges. They appear explicitly because setting `allowed_ips` replaces the proxy's default, which is those same ranges. The last entry, `127.0.0.0/8`, is loopback and is meant only for local testing like yours. MCP tunnels on Claude Platform are in research preview.